**Six models to check before relying on summaries in Bedrock**

Claude Opus 5.6, Opus 4.6, Sonnet 5.6, Sonnet 4.6, Fable 5.2 and Mythos 5.2 are missing from the models that can write an application-requested summary through Amazon Bedrock's Messages API. The eleven that do appear are Claude Haiku 5.5, Sonnet 5, Sonnet 5.5, Opus 4.7, Opus 4.8, Opus 5, Opus 5.5, Fable 5, Fable 5.1, Mythos 5 and Mythos 5.1. The capability is in beta there and goes by the name on-demand compaction.